Being the contact and being the reviewer are separate roles for a platform that offers Enterprise Frontier Safeguards (EFS). The platform is the contact for all its customers' cases, and the EFS FAQ leaves out companies that obtain EFS through a platform. It is the reviewer only for customers whose bucket it holds. Where a customer has their own bucket, the customer reviews and the platform is unable to respond. These roles apply to EFS Safety Cases.